**Q: I copied my Claude API curl command over to Google Cloud (Anthropic managed) and kept `Authorization: Bearer $ANTHROPIC_API_KEY`. It's the same header, so that should fetch my Managed Agents session events, shouldn't it?**

The header name is the same, but the token is different. On Google Cloud (Anthropic managed), the List Events request of the Claude Managed Agents beta uses a Google application-default access token as its bearer token. The command `gcloud auth application-default print-access-token` prints that token, and you can run it inline:

```bash
curl https://claude.googleapis.com/v1/projects/$ANTHROPIC_GOOGLE_CLOUD_PROJECT/locations/global/workspaces/$ANTHROPIC_GOOGLE_CLOUD_WORKSPACE_ID/invoke/v1/sessions/$SESSION_ID/events \
    -H 'anthropic-version: 2026-10-21' \
    -H 'anthropic-beta: managed-agents-2026-04-01' \
    -H "Authorization: Bearer $(gcloud auth application-default print-access-token)"
```

Change the URL as well, since Google Cloud requests go to `claude.googleapis.com` with the project and workspace in the path. The Anthropic API key belongs to the request at `api.anthropic.com`.